**Road trip planner in claude-quickstarts: how do the agents get created?**

They are declared in YAML files and then created from the command line. In the anthropics/claude-quickstarts version of this Claude Managed Agents example, the `agents/` directory holds YAML definitions for the two agents, the environment and the vault. You create those resources with the setup script and the `ant` CLI, a command-line tool:

```
./agents/setup.sh
```

This arrangement came with the move from anthropics/claude-cookbooks. The `npm run setup` command from the old cookbook version is gone.